**The "universal fix" in Agent Battle's `cwc-fix`**

The universal fix is the name that Agent Battle's `cwc-fix` command (anthropics/cwc-workshops) gives to one line, recommended for when in doubt:

```bash
./setup.sh --restart && rm -f .agent_cache.json
```

It produces a fresh world, a fresh bot, a fresh relay registration and a fresh agent, and it takes about 30 seconds. Claude is then to tell the participant to re-run `python3 my_agent.py`.